Sofia automates builds in a Claude Desktop session on an SSH host. Her Python script downloads to her laptop, the PowerShell script next to it doesn't, and the packaged `.jar` is refused as well.

These results follow from `remoteFileDownloads`, the key (Claude Desktop 5.1231.0 or later) that chooses which files users can download from an SSH host or a Code session in WSL. Under both `limited` and `all`, Claude Desktop refuses a fixed list of file types that an operating system can run or act on when opened, such as `.exe` and `.jar`. It decides by the file's extension. Scripts such as `.py` and `.sh` aren't on the list.

Scripts such as `.js`, `.ps1`, and `.bat` can be downloaded only under `all`, and only in Claude Desktop 19.28495.1 or later. Sofia needs both conditions for the PowerShell script, and neither value releases the `.jar`.